**Questions and answers: how an Agent Battle agent reaches its bot**

*What is Agent Battle?*
It is a workshop demo in Anthropic's anthropics/cwc-workshops repository on GitHub, not maintained and not an official Minecraft event. Over 45 hands-on minutes, participants work with Claude Managed Agents: an agent running in Anthropic's cloud controls a Minecraft bot on the participant's machine through MCP. Most diamonds wins, and fewest tokens breaks ties.

*What sits between the agent and the bot?*
The event server in `agent-battle/event` does. It is one process, and besides relaying to bots it provides the leaderboard, admin panel, API and a wiki MCP server.

*Which address does the agent call?*
Each participant's bot is exposed as an MCP endpoint at `/p/<key>/mcp` on the event server. Traffic to that endpoint is relayed over a WebSocket that the bot itself opened.

*Does a participant need a tunnel or a public address?*
No. The bot connects outbound to `/relay/ws`, so participants create no tunnels, and the public URL belongs to the event server alone.

*Is there another MCP server on offer?*
A Minecraft-wiki MCP server runs at `/wiki/mcp`. The README describes it as the opt-in participant lever.

*Can the bot's connection be interrupted?*
When the event server is hosted on Google Cloud Run, the README says WebSocket connections there are capped at 60 minutes. Reconnection is automatic, and if the cap is hit during a run the bot shows as "bot offline" for a few seconds.